**Taxes and customer payments in Zoho Books**

Listing taxes, updating a tax, getting a customer payment and deleting a customer payment are four operations named in one Claude marketplace tool list. The matching names are `list_taxes`, `update_tax`, `get_customer_payment` and `delete_customer_payment`. They are offered by the Zoho Books plugin on claude.com, whose page tells users to stick to plugins from developers they trust, since the available tools are outside Anthropic's control.